Description is the competency of the 4D framework (Delegation, Description, Discernment, Diligence) that concerns clear communication with AI. The Claude Academy course "AI Fluency: Framework and foundations" teaches it in three forms: Product Description, Process Description, and Performance Description. The same learning objective also includes foundational prompting techniques.